**Q: I estimate my Claude costs by character count. Two inputs of 100 characters should cost the same, yes?**

No, character count alone doesn't determine the cost. Claude usage is measured in tokens, which are chunks of text that each carry a numerical ID from a vocabulary the model learned. Equal-length inputs can split into different numbers of chunks. For example, a 100-character URL costs more tokens than a 100-character sentence. Most public tokenizers (the tools that do the splitting) assign one token per word or subword, and they chop rarer words into pieces, so what the text contains matters as well as how long it is. Since tokens drive both your API bill and how quickly you hit a rate limit, estimate in tokens instead of characters.